Three idle reasons share a single `break` in a Claude Managed Agents stream consumer: `end_turn`, `retries_exhausted` and `budget_reached`. The code never lists them. It tests for the one reason that keeps the loop alive and lets the rest fall through, as this TypeScript shows:

```ts
for await (const event of stream) {
  handle(event) // your handler, called first
  if (event.type === 'session.status_terminated') break
  if (event.type === 'session.status_idle') {
    if (event.stop_reason.type === 'requires_action') continue
    break
  }
}
```

This pattern is the idle-break gate. A self-hosted client adds one check, surfacing a `requires_action` idle that has no pending call to answer.